A paying Claude subscriber who opens the Claude Console and sees a request to add credit has not hit a mistake. The request appears because use of the Anthropic API is billed separately from a Claude plan. Subscribers on Max, Ultra, or Team can claim the monthly API credits included in those plans by linking their Console organization to the plan.